"Confirm Integration Surface" is the first check in the Video SDK React Native runbook of the partner-built Zoom plugin (anthropics/knowledge-work-plugins). It asks the developer to confirm that the app is a Video SDK custom session flow for React Native and not a Meeting SDK flow. It also asks whether the UI and state are driven by session events instead of meeting semantics. A final note says that wrapper platforms require synchronization checks on the bridge between the JavaScript (JS) side and the native side.